An insurance analyst receives conclusions from Claude but wants to see how each one was reached, kept apart from the final reply so she can review it.

XML tags combined with chain of thought prompting fit this. Chain of thought means Claude explains its thinking step by step. A reference answer in the July 2024 Claude Cookbook guide "Retrieval augmented generation", written for Claude 3-era models, says that tags such as `<thinking>` and `<answer>` can be paired with this technique so that Claude shows its reasoning. Its example prompt is:

```
Before answering, explain your reasoning step-by-step in <thinking> tags
```

Working with a Claude 3-era model, the analyst adds that line to her prompt, uses `<answer>` tags for the conclusion, and reads the `<thinking>` part to follow the reasoning. The same evaluation set lists latency as a factor to weigh before using chain of thought.